# Case study: one Claude for M365 identity, several surprises

Priya's company runs Claude for M365 through a third-party platform with no Claude account sign-in. Her identity for chat history is therefore a one-way hash of her directory object ID, taken from the Microsoft Entra ID sign-in in Office. The history key holds nothing readable about her, and usage events include the hash. Had she signed in with a Claude account, including under Enterprise Admin Console management, that account would be the identity instead.

**The laptop.** Priya opens the add-in in Word on a second machine. Her hash is the same on every device, yet the history list is empty. A matching identity does not bring conversations along, because storage is per device and does not sync.

**The meeting-room PC.** On this machine, Office has never supplied the Entra ID sign-in to the add-in, so her chats are saved under a per-installation identifier. Her colleague Tom later signs in to Office there. Where Office supplies the sign-in, Tom would see only his own conversations. Here it does not, so the two of them can resolve to the same identity and share a single list.

**After Office starts supplying the sign-in.** Priya returns to the meeting-room PC, and the add-in now recognizes her directory account. Her earlier chats on that machine are no longer listed. They were saved under the installation's identifier, so they belong to the installation and not to her account. They remain on disk, and the add-in does not move them to her Entra ID sign-in.